**The `abuse_decision_received` activity type**

`abuse_decision_received` is an activity type in the Claude Compliance API, returned by `GET /v1/compliance/activities`. It records that an external anti-abuse service reported a consequential decision about a sign-in or sign-up attempt. The `decision` field states the decision applied to the session and takes the value `"blocked"` or `"unspecified"`. An optional `abuse_session_id`, which may be null, holds the anti-abuse service's opaque session identifier and exists for correlation.